Marisol, a technical writer, bundled her editing skills and a review agent into a Claude Code plugin, a directory that Claude Code loads as one unit. Colleagues keep asking for it, and she isn't sure how to get it off her laptop.

A Claude Code plugin built locally exists only on its author's machine until the author shares it, and there are three routes. Marisol can send it directly to a few people as a directory or a `.zip`, with nothing published. She can list it in her own marketplace, which teammates add once before installing the plugin by name and receiving her updates. Or she can submit it to Anthropic's directory, where, after it passes review, people can add it on claude.ai and in Cowork, and it reaches Claude Code through their account. For two colleagues the direct route is enough, while a team that wants updates fits the marketplace.